A ski-rental kiosk reads what customers write about their experience and must file each person under `beginner`, `intermediate` or `expert`. Answers such as "fairly confident" keep turning up, and the developer maintains a growing table that maps them to the three levels.

Structured outputs on the Claude API, set through `output_config.format`, make a response follow a schema. An `enum` in that schema limits a value to a fixed set of options, so listing the three levels as the `enum` for the skill field takes over the mapping table's job.

The limit has one exception: capitalization on Claude 5.5 and earlier models. If the kiosk runs on Claude Haiku 5.5 (`claude-haiku-5-5`), its code shouldn't rely on the `enum` to fix the letter case of the value. The request ends `messages` with a `user` message and needs no prefilled `assistant` text.